A solo advisor likes to keep her analytics library tidy and doesn't want client portfolios appearing there unannounced. She still wants a review done today.

The portfolio-rebalance-review skill in Anthropic's Claude for Financial Advisors plugin puts that choice with her. Its analytics pass, which covers the platform's risk and stress-test analytics, runs only when the analytics platform is connected and the advisor agrees to the portfolio save it needs. Claude is told to ask plainly, once per conversation, before the first save.

If she doesn't agree, the review carries on without the analytics, and the closing message says verbatim: "[platform]'s risk and stress-test analytics aren't in this review: they run only on a saved portfolio, and nothing was saved there without your OK." If she agrees, every save that happened is named in the close, one line each, without her asking.